During planning meetings for a museum audio-guide app that uses Claude, a front-end developer keeps hearing vocabulary she cannot pin down. She has started a private notes file of language-model jargon with her own guessed definitions, and twice her guess turned out to differ from what a teammate meant.

The Claude Platform Glossary can replace that notes file. It covers key terms and concepts for working with Claude and language models, so its scope takes in language models generally as well as Claude itself. Its address is:

https://platform.claude.com/docs/en/about-claude/glossary

When an unfamiliar term comes up, she looks for it in the Glossary and shares the link with the team so that everyone reads the same explanation. For lessons on actually building with Claude she would turn to Anthropic's Courses, since the Glossary's subject is terms and concepts.